Because his agent only ever sends its token in a header, a C# developer of a fleet-maintenance dashboard assumed that he could skip saying so when he stored the token. His self-hosted Claude Managed Agents server answered with a `400` error that named the missing field.

The token is an environment variable credential: the sandbox sees a placeholder, and the egress gateway, a proxy between sandboxes and the internet, puts in the real value. On a self-hosted server, such a credential's `injection_location` can't be left out, and it has exactly one accepted value in JSON:

```json
{"header": true}
```

A request that omits the field or gives it another value is refused with the `400` error. The field's spelling depends on the SDK language. He writes `InjectionLocation` in C#, as Go developers do, while Java and PHP use `injectionLocation`.